**Recipe: a polling job that clears the queue and exits**

Use this recipe when a scheduled job, and not a long-running process, should pick up sessions for a self-hosted environment in Claude Managed Agents (beta, header `managed-agents-2026-04-01`). It relies on the work poller, the SDK helper that claims work items and gives each session to your loop. The names below are Python's (`work.poller()`); TypeScript uses `new WorkPoller()` and Go uses `environments.NewWorkPoller()`.

1. **Turn on `drain`** (Go: `Drain`). With it, the poller stops polling once the queue is empty instead of waiting for more work to arrive, which lets the job end.

2. **Choose how long each poll waits.** Left alone, the poller makes a 999ms long-poll, and the helper issues the next poll automatically. `block_ms` (TypeScript: `blockMs`; Go: `BlockMs`) shortens that wait. Its unit is milliseconds, and a number must fall between 1 and 999, so `250` is valid while `0` and `5000` are not.

3. **Or skip the wait.** A non-blocking check is requested with a null value, not with a number. Python passes `None`, TypeScript passes `null`, and Go passes `param.Null[int64]()`.

4. **Pick up abandoned claims.** Work items can be claimed and then never acknowledged. Give `reclaim_older_than_ms` (TypeScript: `reclaimOlderThanMs`; Go: `ReclaimOlderThanMs`) a duration in milliseconds, and items that went unacknowledged for that long are reclaimed. A value of `30000`, for example, means 30 seconds.

The three options answer separate questions. `block_ms` governs a single poll, `drain` governs whether polling goes on after the queue empties, and `reclaim_older_than_ms` governs claims that nobody acknowledged.